Two commands in Anthropic's Regulatory Counsel Plugin, `/regulatory-legal:gaps` and `/regulatory-legal:comments`, rest on one common framework for tracking gaps and comments. Before either the gaps skill or the comments skill begins substantive work, it loads that shared reference. The reference is a skill of its own, flagged `user-invocable: false` so that a user cannot run it as a command. It sits in the regulatory-legal folder of the claude-for-legal GitHub repository, and its name is gap-surfacer.